A school district's reporting clerk saves a query's output into a summary table. It worked the first morning and failed the second, though nothing in the SQL had changed.

A default setting in the BigQuery query job configuration would produce exactly this. The bigquery-api skill in claude-tag-plugins explains that `writeDisposition` defaults to `WRITE_EMPTY`, which fails if the destination already has data. The other choices are `WRITE_TRUNCATE` and `WRITE_APPEND`.

A second setting, `createDisposition`, is either `CREATE_IF_NEEDED`, the default, or `CREATE_NEVER`. The default fits her first morning, when the table did not yet exist.

For the daily refresh she sets these fields inside `configuration.query`:

```json
"destinationTable": {"projectId": "p", "datasetId": "d", "tableId": "t"},
"createDisposition": "CREATE_IF_NEEDED",
"writeDisposition": "WRITE_TRUNCATE"
```